Undoing an access rule on a plugin that a Claude Enterprise organization owns takes one call, whether the rule covered everyone or a single group: `DELETE /v1/organizations/plugins/{plugin_id}/installation_settings/{target}`. A `POST` to that same path sets such a rule. To check the current state first, drop the `{target}` segment and send `GET /v1/organizations/plugins/{plugin_id}/installation_settings`. The Plugins API calls these rules installation settings.